A QA team has an agent that clicks through a desktop accounting program to check each release. It ran on Claude Opus 5 through the Claude API with the `computer_20251124` tool and its beta header. With the model set to `claude-fable-5-2`, the requests return a 400 error.

That tool is the earlier version of computer use. Claude Fable 5.2 rejects it on every platform except Amazon Bedrock, so the team's Claude API requests are affected.

The replacement is the computer use toolset. The team declares `computer_toolset_20260801` where `computer_20251124` used to be. Swapping the name is only part of the work, because the agent loop also has to be updated for the toolset. On Amazon Bedrock, Claude Fable 5.2 doesn't return this error for the earlier tool.